`api-credential-lifecycle` is among the 12 skills of API Connections - Automations.app, a plugin that Automations.app offers through the Claude marketplace. What it drafts is a secure lifecycle plan for API credentials. The plan addresses encrypted storage, expiration, rotation, disconnect and revocation verification.